**Q: In the Claude Cookbook content moderation guide, what goes into the prompt that turns a policy into rules? Just the policy text?**

The policy alone isn't enough, because Claude has to know which fields exist and what a valid rule looks like. In "Content policy enforcement with Claude," the compiler prompt carries three more things:

- The extraction schema, which defines the typed fields extracted from content, such as `ad_category` and `target_min_age`.
- The context schema, which describes placement facts that extraction can't know: `country`, `state`, `channel` and `advertiser_tier` in the synthetic ad example.
- The rule-format spec, which describes the JSON rule language and includes six compilation rules, among them "never invent fields."

In the Python notebook, both schemas are passed alongside the policy text:

```python
compiled, attempts = compile_policies(policies, schema, context_schema)
```